During code review at a customer-survey startup, a reviewer questions a nightly C# job that records all Claude models for the team's evaluation spreadsheet. The job awaits `client.Models.List()`, loops over `page.Items`, and treats the outcome as the full list. The author offers to write a loop that fetches further results by hand.

The reviewer's doubt is justified. In Anthropic's C# SDK, the `Items` property of a list page such as `ModelListPage` contains just one page of results. A hand-written loop is unnecessary, though, because the page object has a `Paginate()` method that iterates over every page:

```csharp
var page = await client.Models.List();
await foreach (var m in page.Paginate())
{
    Console.WriteLine(m);
}
```

The first `await` has to stay. `client.Models.List()` returns a `Task<ModelListPage>`, which is not directly async-enumerable, so `await foreach` belongs on `page.Paginate()` and fails on the task itself.